**When a floor plan is too hard to read**

More than a quarter of machines with `unsure` labels, or text that cannot be made out at normal size, halts the floor-view setup in Claude for Manufacturing. Claude is instructed to ask for a larger export or a clearer plan and not to guess. That one-quarter threshold is only a starting cutoff, and plants do not set it. The `daily-production-report` skill records this outcome as `poor` in `read_confidence`, whose other values are `partial` (some labels `unsure`, each one listed) and `clean` (every label `clear`).